`/connect-zoom` is the route that starts Zoom user authorization in the SaaS OAuth guide of the partner-built Zoom plugin (Anthropic's knowledge-work-plugins repository). It generates a state value, saves it as `req.session.oauthState`, and redirects the user to `https://zoom.us/oauth/authorize` with four query parameters: `response_type=code`, `client_id`, `redirect_uri` and `state`.

```javascript
app.get('/connect-zoom', (req, res) => {
  const state = generateSecureState();
  req.session.oauthState = state;
  
  res.redirect(
    `https://zoom.us/oauth/authorize?` +
    `response_type=code&` +
    `client_id=${CLIENT_ID}&` +
    `redirect_uri=${REDIRECT_URI}&` +
    `state=${state}`
  );
});
```